Access to Dreams, the Claude Managed Agents feature that has Claude curate an agent's memory from past sessions, is granted on request. The Claude API lists it as a research preview, and the request form is at https://claude.com/form/claude-managed-agents. Two beta header values belong to the feature: `managed-agents-2026-04-01` and `dreaming-2026-04-21`.